# Runbook: free the leftover volume of a deleted session on GKE

This procedure is for self-hosted Claude Managed Agents on Google Kubernetes Engine. Use it when a session was deleted without being archived and its `/workspace` volume remains. On other clusters, substitute `sandboxclaims` for `sandboxes`.

**Before acting,** allow for normal timing. The dispatcher, which manages sandbox pods and their volumes, usually needs up to 20 minutes after a deletion, compared with about 5 after an archive or a session-ending error. It frees nothing while the server is unreachable or refusing its environment key.

**1. Look up the session ID.**

```bash
kubectl -n cma logs deployment/cma-dispatcher --since=6m \
  | grep "could not check the claim's session" | grep "403 Forbidden"
```

Each line can point to a session that looks deleted and still holds a volume, and the ID follows `session_id`. These lines are written every 5 minutes, so if yours is absent, wait that long and rerun. When it is absent a second time, query directly:

```bash
kubectl -n cma get sandboxes -l anthropic.com/session-id=<session-id>
```

An empty result means that the volume is gone. A listed sandbox means you continue.

**2. Prove the session is deleted.** Forward the server's port, set `ANTHROPIC_API_KEY` to the server API key, and run:

```bash
ant --base-url http://127.0.0.1:8400 beta:sessions retrieve --session-id <session-id>
```

Proceed only on `404 Not Found` with `Session not found`. If a session is printed, it still exists, so stop.

**3. Remove the object that owns the volume.**

```bash
kubectl -n cma delete sandboxes -l anthropic.com/session-id=<session-id>
```

The session's files are removed with it, with one exception. A storage class whose reclaim policy is `Retain` keeps the disk and files after this command, and even after an uninstall.